# Wait, terminate or retry? Choosing an action while a self-hosted Claude Managed Agents migration is stuck

On Kubernetes, an upgrade of self-hosted Claude Managed Agents runs a migration Job that changes the database schema before the servers start. When `helm upgrade` hangs, gather evidence first. With `$server` holding the server Deployment's name in the same terminal, run:

```bash
kubectl -n cma-server logs job/$server-migrate
kubectl -n cma-server get job $server-migrate
```

Do this while Helm is still waiting, since the log can vanish after the Job stops retrying. Then pick an action.

**Wait for the Job** when the log shows no problem. The Job outlives a Helm timeout, a large database might simply be slow, and an early retry would restart any unfinished index build.

**Wait for the other transaction** when the log repeats either of these lines:

- `a migration still waits for {lock}`
- `the database ended a migration's wait for {lock}`

Both point to a transaction that is blocking the migration. Letting it complete is the preferred choice.

**Terminate the blocker** when waiting isn't possible and losing its uncommitted work is acceptable, because that work is discarded. Take the `pid` from the log line. If none is given, apply `pg_blocking_pids(pid)` to the waiting migration's row in `pg_stat_activity`. Then run:

```sql
SELECT pg_terminate_backend(<pid>);
```

**Retry** with `helm upgrade` once the Job has finished or, in the blocked case, once it has finished or failed.